Dana contributes to many repositories and is happy for Claude Code to open pull requests through her GitHub MCP server. For one group of repositories, though, she wants to be asked first, without being prompted for all the others.

Claude Code 2.1.352 made this possible in settings files. Deny rules, which refuse an action, and ask rules, which prompt before it, can now target one parameter of an MCP tool, meaning a tool that an MCP server provides, rather than only the tool as a whole. The changelog's example is:

```
mcp__github__create_pull_request(repo:acme*)
```

The rule names the tool, `mcp__github__create_pull_request`, and in parentheses the parameter `repo` with the pattern `acme*`. Dana can list such a rule as an ask rule to get a prompt, or as a deny rule to block those calls.